Whenever a new AI model is announced, Dr. Chiamaka Obi, who leads a genomics core, reads the headline scores and still cannot tell her team whether to change anything. Claude Academy's beta course AI Fluency for Scientists recommends that she build her own benchmark, a fixed set of five tasks drawn from her work. New models come out often, and their public scores say little about one person's job. A personal benchmark gives her a repeatable measurement, so she can tell within minutes whether a new model handles her tasks better. The course also has her decide ahead of time what she will do once a model does improve. The part "Set benchmarks for the progress that matters to you" covers this.